Efficient mode is a Claude Enterprise admin setting that keeps the unified Claude experience on Sonnet and Haiku models. Anthropic introduced it as a new setting with the unified experience, the merger of Claude chat and Claude Cowork that became generally available for Enterprise plans on October 23, 2026. It is one of four controls admins have for managing usage.